**`_tools.json` in Claude Code plugin eval mocks**

`_tools.json` is an optional file that sits beside the tool files in a `mocks/<server>/` directory of a Claude Code plugin eval suite, run with `claude plugin eval` (v2.1.269 or later). It stores a `tools/list` response saved from the real MCP server. With it in place, the mocked tools carry their true descriptions and input schemas; without it, they get a permissive placeholder.

```text
mocks/tracker/
  _tools.json
  get_issue.md
```